**Spotting tool schemas that may not be portable across clients**

A Model Context Protocol tool schema can contain a construct that a shipping client refuses outright, or one whose handling is uneven. The first case earns a red `!` on the tool in the list, and the second a yellow `?`. For every finding, a suggested fix is given in the details pane. This portability flagging is part of the tool list in the MCP Inspector TUI, the Inspector's terminal client.